# Briefing: what Artifact responses look like in Anthropic's Compliance API

This briefing is for engineers writing a client for the Artifact endpoints of Anthropic's Compliance API. An Artifact is a page, site or document made in a Claude product. Four response behaviors affect how the client is written.

**The current-content download has no declared length.** `GET /v1/compliance/apps/code/artifacts/{artifact_id}/content`, named Download Code Artifact Content, streams the Artifact's current content as the response body. The data comes in chunks without a `Content-Length`, so a client cannot rely on that header for the size.

**A ZIP archive depends on three conditions.** Download Code Artifact Version Content, `GET /v1/compliance/apps/code/artifacts/{artifact_id}/versions/{version_id}`, returns a ZIP archive of a version's files when all of these hold:

- The request uses `multi_file_format=zip`.
- The version has more than one file.
- The Artifact is not a Claude Doc or a Claude Sheet, meaning that its `artifact_type` is neither `claude_docs` nor `claude_sheets`.

**A 200 on delete marks a start.** For `DELETE /v1/compliance/apps/code/artifacts/{artifact_id}`, which is permanent and cannot be undone, status 200 means that deletion has been initiated and the Artifact has been claimed. Removal of the content finishes asynchronously.

**The delete response reports the ID twice.** The `ArtifactDeleteResponse` object confirms deletion through `type`, which is the constant `"code_artifact_deleted"`. It gives the deleted Artifact's ID in `code_artifact_id` and again in `id`, always with the same value. Clients should read `code_artifact_id`, because `id` is deprecated in its favor.